Aisha, a consultant, moves among six client codebases in a typical week. She keeps retyping the same working habits into Claude Code each time she opens a different project, and she wants them to follow her everywhere.

Claude Code supports this through user-level files. All file-based methods of instructing Claude Code have a user-level counterpart, and that counterpart is loaded for every Claude Code session regardless of which repository the user is in. CLAUDE.md, subagents and output styles are examples of instructions kept in files.

Aisha can write her habits once in the user-level version instead of copying them into each client's project files. Anthropic's June 18, 2026 article on steering Claude Code recommends local files for personal preferences, such as "always use semantic commit messages", and keeps project-level files for team-wide preferences specific to a given codebase.